Features shipped 40% faster, and the replacement of legacy testing infrastructure took hours where it would otherwise have taken weeks. Anthropic attributed these outcomes, in its December 9, 2025 article on enterprise AI agents, to a healthcare company that gave Anthropic's Claude Code tool to its whole engineering team. That company was Doctolib.